Access requests at a grocery cooperative go into a queue read by several workers at once. On busy mornings, when many stores ask for the same ordering plugin, a few requests end in `503` and are marked permanently failed.

The workers call the Plugins API (Claude Enterprise only; Enterprise Admin API key with `write:plugins`) at `POST /v1/organizations/plugins/{plugin_id}/installation_settings/{target}`, which sets who can use an organization-owned plugin. When several such writes for one plugin arrive together, the server processes them one after another and can answer some with `503` instead of applying them.

Two changes fix the queue. First, route jobs by `plugin_id` so that a plugin's installation-setting writes go out one at a time. Second, treat this `503` as temporary: it carries the header `x-should-retry: true`, and the write is safe to repeat after waiting a second or two.